**Q: I inherited an organization with several trusted OIDC providers set up for workload identity federation on the Claude API. Can I find out who added or changed each one, and when?**

Yes, the beta `BetaFederationIssuer` object carries that information in three pairs of fields:

- `created_at` and `created_by_actor_id` cover creation.
- `updated_at` and `updated_by_actor_id` cover the last update.
- `archived_at` and `archived_by_actor_id` cover archiving.

The timestamps use date-time format, and `archived_at` can be null. Each actor field holds the tagged ID of whoever performed the action, prefixed `user_` or `svac_`. All three actor fields may be null, so any script that reads them should handle a missing value.